# Built-in connectors in Claude Desktop on 3P

Claude Desktop on third-party (3P) deployments carries copies of some MCP (Model Context Protocol) servers inside the application. These are called built-in connectors, or built-in servers. An administrator does not install or host anything for them. Adding an entry to the `managedMcpServers` configuration activates a server, and the app then runs it.

## The three bundled servers

| `server` value | What it gives Claude access to |
| - | - |
| `microsoft365` | Outlook mail and calendar, OneDrive, SharePoint and Teams, through Microsoft Graph |
| `websearch` | Web search through Brave, Tavily, Exa or a search endpoint that the organization hosts |
| `github` | Repositories, issues, pull requests and other GitHub data, on github.com or GitHub Enterprise Server |

## How an entry identifies its server

Remote and stdio entries in `managedMcpServers` describe their server with `url`, `transport` or `command` fields. A built-in entry replaces those with one field, `server`, whose value is a name from the table. The GitHub entry, for example, contains this field:

```json
"server": "github"
```

The two styles cannot be combined. An entry that has `server` together with any remote or stdio field is rejected.

## Where the data travels

A built-in server is a local process on the user's device, and its calls to the data provider leave from that device. For that reason neither data nor tokens pass through Anthropic's infrastructure. This does not mean that the content stays on the device. Whatever Claude reads through the connector, such as an Outlook message or a GitHub issue, becomes part of the conversation, and the conversation goes to the organization's inference provider.